Preparing a Linux machine to join a Zoom Video SDK session means installing system dependencies first. After `sudo apt update`, a single `sudo apt install -y` call brings in build-essential, gcc and cmake; libglib2.0-dev and liblzma-dev; eight libxcb packages (libxcb-image0, libxcb-keysyms1, libxcb-xfixes0, libxcb-xkb1, libxcb-shape0, libxcb-shm0, libxcb-randr0 and libxcb-xtest0); and libgbm1, libxtst6, libgl1, libnss3, libasound2 and libpulse0. This is the list given by the Session Join Pattern guide, part of the partner-built Zoom plugin in Anthropic's knowledge-work-plugins repository.